**Proof attached to Claude Tag tasks**

Proof, in a Claude Tag thread, is the evidence that Claude attaches to finished work: the source link, the chart, the test output or the diff. Claude Tag is Claude in Slack. Ask for proof on tasks that Claude closes itself, which are the ones that end when an objective check passes. Having it in hand lets the requester confirm the work without going through every step Claude took to get there.